**Errors that point to who is in the Slack channel (Claude Tag)**

When Claude reports HTTP 403 with `denied by policy: proxy-supplied org credentials, header values, and re-routing are not available to channel-scoped sessions`, or a 403 starting `request blocked: no rule`, look at the channel's membership and sharing. The same goes for HTTP 502 with `injection failed: this connection isn't available in this channel`, or a 502 containing `no identity token was issued`. These are among the errors Claude Tag gives when a federated connection is unusable in a channel that has a Slack guest, is shared with another company through Slack Connect, or spans workspaces in an Enterprise Grid.